# A mentoring conversation: how many tool calls will Claude make?

Two developers were pairing on a calendar assistant that uses Claude API tool use through the Anthropic Python SDK with `claude-opus-5-6`.

**Junior:** My script sends the request, runs the tool Claude asks for and sends one follow-up. What's wrong with that?

**Senior:** It bakes in the belief that there is exactly one call. Real tasks often need more. Take the prompt in Anthropic's tutorial: check Monday, March 30, 2026, then add a one-hour planning session that avoids conflicts. The agent has both `list_calendar_events` and `create_calendar_event` in its `tools` array, so it can inspect the day before booking. In the expected output, Claude spots a meeting from 2pm to 3pm and puts the session at 10am to 11am.

**Junior:** Then I'll hardcode two rounds.

**Senior:** Don't pick a number. The loop might run once or several times, depending on how Claude breaks the work down. Let the response tell you:

```python
while response.stop_reason == "tool_use":
```

That line drives what's called the agentic loop. `stop_reason` says why Claude stopped, and `"tool_use"` means that it's waiting for tool output. On each pass you run whatever was requested, add the results to the conversation history, and call the API again so Claude can continue.

**Junior:** So I exit on `"end_turn"`?

**Senior:** The condition is broader than that. You leave as soon as the value is anything other than `"tool_use"`.

**Junior:** And where's the sentence I show the user?

**Senior:** It's in the last response. Search its `content` for the first text block:

```python
final_text = next(block for block in response.content if block.type == "text")
print(final_text.text)
```